A gardening newsletter uses Claude to research pest outbreaks on the web. Long pages full of irrelevant text crowd the conversation, so the developer starts sketching a script that would trim results before Claude reads them. He also guesses he must hand Claude a sandbox to do any trimming itself.

The web search and web fetch tools in the Claude API offer dynamic filtering for this job. With dynamic filtering, Claude filters results inside the code execution environment, a sandbox for running code, before those results reach the context window. Code execution is what powers the feature, but he has nothing extra to set up for it. When dynamic filtering runs, the API automatically provisions the code execution that the request needs. He does not add the code execution tool to his `tools` list for the sake of filtering.